**`list_tools` in a Python MCP client class**

`list_tools` is an async method on the custom MCP client class in the Claude Academy course "Claude with Amazon Bedrock". It asks the client session, which is the MCP Python SDK's connection to the MCP server, for the available tools. The method awaits the session's own `list_tools()` call and returns the `tools` attribute of the result, typed as `list[types.Tool]`.

```python
async def list_tools(self) -> list[types.Tool]:
    result = await self.session().list_tools()
    return result.tools
```